**Resuming requests under server-side fallback: rules in brief**

A resuming request continues a paused turn with Resumable Messages, a Claude API beta. When the turn also uses server-side fallback, these rules hold:

- `model` and `fallbacks` stay as they were.
- The model that paused continues, even when that is the fallback model.
- The resuming request doesn't fall back.
- If Claude refuses it, the client starts the turn again. After a pause at `pause_turn`, a retry on another model might be possible instead.